# How to connect Claude Code to a Claude apps gateway signed by a private CA

Use these steps when your organization's own certificate authority (CA) signs the TLS chain of the Claude apps gateway. If a developer's machine lacks that CA in its trust store, Claude Code's `/login` fails with `SELF_SIGNED_CERT_IN_CHAIN` or "Could not verify the gateway's TLS certificate".

**1. Find out whether the CA is in the operating system's trust store.** Your answer selects step 2 or step 3.

**2. If it is installed, check the runtime.** Reading the OS trust store is the default on the Claude Code native binary and on Node 22.15 or later, so make sure developers are on a current runtime. The `CLAUDE_CODE_CERT_STORE` variable controls whether Claude Code behaves this way.

**3. If it isn't installed, supply the CA directly.** Set `NODE_EXTRA_CA_CERTS` to the CA certificate PEM before launching Claude Code:

```bash
export NODE_EXTRA_CA_CERTS=/path/to/company-ca.pem
claude
```

Then run `/login`.

**4. Tell developers to expect a fingerprint prompt.** Trusting the CA doesn't remove the trust prompt on first connection, where Claude Code asks the developer to accept the gateway's certificate fingerprint.

**5. Treat a recurring prompt as a gateway-side problem.** A developer who sees the trust prompt again and again is receiving a certificate that rotates per replica or per request. Fix that where the gateway is deployed: put a stable certificate on the ingress, or terminate TLS in one place and run the gateway replicas over plain HTTP on the internal side.